`sts.googleapis.com` is the API that exchanges Claude's token for a Claude Tag Google Cloud identity connection. If the workload identity pool's project is inside a VPC Service Controls perimeter that restricts this API, add an ingress rule for it in that project and allow any identity (`ANY_IDENTITY`). Google requires this rule to allow any identity. As a result, anyone can send a token to any pool in the project, so check first that Claude's provider has its attribute condition and that other providers accept only tokens you trust.